A move from non-promptable to promptable can come from a small product decision on Claude Platform, where offerings are classified by what end customers (a product's users) can do. Several changes have this effect: letting users open a chat on a meeting recap and get open-ended output, allowing a support assistant to write code or essays on request, displaying Claude's unrestricted replies beside catalog listings, and having a summarizer follow instructions that a user placed inside the file.